**Q: When I ask AI to analyze my numbers, I get a long response and can't tell whether it's any good. Is there something I should do beforehand?**

Write a short brief before you open the AI tool. Claude Academy's AI Fluency for Small Businesses course recommends taking a few minutes to note three things:

- What you are trying to accomplish, stated specifically.
- What you already know or suspect from looking at the data yourself, as 2–3 observations or patterns.
- What a useful output would look like, such as a summary, specific trends, or a list of anomalies.

The clearer the brief, the easier it is to evaluate what comes back. Your own observations give you something to check the AI's response against.